**Q: We build one C++ codebase against several Zoom Meeting SDK Linux versions, and the join-token field name differs. Is there a clean compile-time approach?**

Use preprocessor macros that you define yourself. The Meeting SDK Linux guide in the Zoom plugin from Anthropic's knowledge-work-plugins repository has the developer define a macro that signals field existence at compile time, then select the field accordingly:

```cpp
#ifdef HAS_APP_PRIVILEGE_TOKEN
    params.app_privilege_token = token;
#elif defined(HAS_ON_BEHALF_TOKEN)
    params.onBehalfToken = token;
#else
    params.userZAK = token;
#endif
```

With `HAS_APP_PRIVILEGE_TOKEN` defined, the build sets `app_privilege_token`. Otherwise, with `HAS_ON_BEHALF_TOKEN` defined, it sets `onBehalfToken`. When neither macro is defined, the code falls through to `userZAK`. Here `params` holds the join parameters for the meeting.